**The CMEK prerequisites are split between Claude Platform and Claude Enterprise. Which set applies to Claude Models on Google Cloud (Anthropic managed)?**

Follow the Claude Platform items, along with every item that names no product. For a customer-managed encryption key (CMEK) from Google Cloud KMS, that includes a workspace that retains data, CMEK turned on for the organization, the Compliance API on, and Anthropic's approval for Access Transparency.

The role is the exception. On Claude Models on Google Cloud (Anthropic managed), you need the `roles/claude.admin` IAM role in place of Organization Admin. You also open the Claude Console from Google Cloud.